The Claude owner at a biotech startup on a Team plan is setting up a catalog of lab plugins for her researchers. The obvious label for it is `life-sciences`, but she can't use that one.

Organization plugin marketplaces in Claude, which Team and Enterprise plan owners create to distribute plugins, can't take a reserved name. Seven marketplace names are reserved:

- `claude-code-marketplace`
- `claude-code-plugins`
- `claude-plugins-official`
- `anthropic-marketplace`
- `anthropic-plugins`
- `agent-skills`
- `life-sciences`

A close imitation doesn't get around the rule, because any name that impersonates an official Anthropic marketplace is blocked as well. She picks a name based on her own company and continues in Organization settings > Plugins & skills.